A pension fund analyst sees that government yields look high, yet she suspects much of that is compensation for expected inflation. She wants to know what is left once inflation is taken out, and whether that level is supporting the economy or holding it back.

Real rate decomposition, the fourth step of the `/macro-rates` command in the LSEG Financial Analytics Plugin (in Anthropic's anthropics/financial-services repository), answers this. The command tells Claude to call `inflation_curve` for the relevant currency, first to search and then to calculate. At key tenors, meaning key maturities, Claude is to apply this formula:

```
real rate = nominal minus breakeven
```

Here nominal is the nominal yield and breakeven is breakeven inflation from the inflation curve. The command then asks Claude to assess whether real rates are accommodative or restrictive, which is the judgment she is after.